**Q: I assumed hookify's configure command only lets me toggle one rule per run, so I'd have to repeat it for each rule. Is that how it works?**

No, several rules can be chosen in a single prompt. The configure command of the hookify plugin in anthropics/claude-plugins-official has Claude call AskUserQuestion, the tool that presents choices to the user, with `"multiSelect": true`. The question is "Which rules would you like to enable or disable?" and the header is "Configure". A shortened version of the call, with one option shown:

```json
{
  "questions": [
    {
      "question": "Which rules would you like to enable or disable?",
      "header": "Configure",
      "multiSelect": true,
      "options": [
        {
          "label": "warn-dangerous-rm (currently enabled)",
          "description": "Warns about rm -rf commands"
        }
      ]
    }
  ]
}
```

Each selected rule then has its state toggled.